**Going beyond seeing that a signature exists**

Noticing that an artifact carries a signature or a published software bill of materials (SBOM) is weaker than checking it yourself. For more assurance about a local Model Context Protocol (MCP) server, actually verify the signatures and attestations, and build an SBOM directly from the artifact. Your registry's attestation verification or Sigstore tooling can handle the first task, and Trivy or Syft the second; these are examples, not requirements. To turn a one-time check into a continuing one, look for launch-time signature verification, which some registries and runtimes support.